**Pairing session: where does a refused turn go?**

Two engineers were working on a Python agent that calls `claude-opus-5-6` through the Claude Messages API and manages its own message thread, the beta feature (`message-threads-2026-08-12`) that stores a conversation on the server between requests.

**Priya:** Your draft appends the user's messages to `history` before calling the API. That list is all we have when a thread can't be continued, because a replay is built from it. Whatever lands there gets resent.

**Tomás:** So I move the write below the call.

**Priya:** Below the refusal check as well:

```python
if reply.stop_reason == "refusal":
    previous_id = None
    return reply
history.extend(new_messages)
history.append({"role": "assistant", "content": reply.content})
previous_id = reply.id
return reply
```

A failed request raises before reaching those lines, and a refused one returns early. Neither enters the history.

**Tomás:** What does clearing `previous_id` achieve?

**Priya:** It ends the thread. We attempt a continue only under `if threaded and previous_id is not None`. That request sends `thread={"type": "continue", "previous_message_id": previous_id}` with just the new messages, no `system` and no `tools`. With no stored id the guard fails, and the next turn becomes a create request carrying the full history.

**Tomás:** Then I can submit the same messages again on that fresh thread?

**Priya:** Leave them out or rephrase them. There is one catch in a tool loop. If the last assistant message in `history` holds a `tool_use` block, and the refused turn was the one delivering its `tool_result`, that call is still pending. The next turn has to include a `tool_result` for it, even when the rest of the refused content is dropped.